Because users read the code of Anthropic's Rust SDK, new code there avoids `macro_rules!` wherever plain code will do, and it does not rely on a macro to cover both stable and beta. The two share a single generic type instead, and its type parameter never needs to be written. Anything that cannot be made generic is written out twice. When the beta copy is long, the anthropic-sdk-rust `CLAUDE.md` puts it in a neighboring file named `beta.rs`.